**`body_ref` and `body_length` in `claude_code.api_response_body`**

`body_ref` is an attribute of Claude Code's OpenTelemetry event `claude_code.api_response_body`, emitted only in file mode. It gives the absolute path to a `<dir>/<request_id>.response.json` file that contains the untruncated response, and it takes the place of the inline `body` attribute. `body_length` reports the untruncated length, and its unit depends on the mode: UTF-8 bytes in file mode, UTF-16 code units when `OTEL_LOG_RAW_API_BODIES=1`. File mode is selected with `file:` followed by a directory:

```bash
export OTEL_LOG_RAW_API_BODIES=file:/tmp/claude-bodies
```